**My paycheck gets divided between a couple of accounts. If I check that through isolved in Claude, the full account numbers stay hidden, right?**

That's right, according to the connector's listing. The isolved People Cloud connector for Claude lets employees review their direct deposit splits, meaning how their pay is divided among accounts, and the listing in the Claude marketplace states that account numbers are "always masked" when you do. You can therefore check how the deposit is split without the complete account numbers being displayed. Whether the direct deposit view is available to you depends on your organization's isolved configuration and the services it has enabled.